Years of machine logs sit on a factory technician's laptop. He concatenates them into one string, sends the whole thing to Claude Sonnet 5.5, and receives an error where he expected a summary.

He has overflowed the context window, the amount of text in tokens that the model can handle in a request. When a prompt exceeds it, the Claude Messages API fails the request with a 400 `invalid_request_error`. This Python SDK call triggers the failure on purpose:

```python
import anthropic

client = anthropic.Anthropic()
long_content = "Please analyze this text. " + "This is sample text. " * 300000
client.messages.create(
    model="claude-sonnet-5-5",
    max_tokens=20000,
    thinking={"type": "adaptive"},
    messages=[{"role": "user", "content": long_content}],
)
```

In the Claude Cookbook's extended thinking example, this request returned the message `prompt is too long: 1800065 tokens > 1000000 maximum`. The first number is the size of the prompt and the second is the ceiling, so the technician can see how much he has to cut before resending.